Amara administers GitLab for a mid-sized software company. A development team has asked to let an AI make code changes from the pipeline, and before agreeing she has two questions: where will the job execute, and will it sidestep the review rules she spent months putting in place?

Claude Code for GitLab CI/CD answers both. The integration, currently in beta, is secure by default because it runs in the team's own GitLab runners, under the project's own branch protection and approvals. Claude Code's tasks run in isolated CI/CD jobs, and the results come back as merge requests.

Amara can have the team add a Claude job to `.gitlab-ci.yml` and keep the API key in a masked CI/CD variable, while her existing protected branches and approval rules continue to apply.